An engineering lead at a property management company keeps a shared spreadsheet where teammates paste tenant emails, rate Claude's summaries by gut feeling, and overwrite last week's ratings. Nobody can say whether the prompt, which runs on Google Cloud's Vertex AI, is better than it was a month ago.

Claude Academy's course Claude with Google Cloud's Vertex AI recommends an evaluation framework for measuring improvement systematically. It has three parts:

- Dataset generation creates test cases that represent real-world scenarios, here realistic tenant emails.
- Automated scoring evaluates outputs with consistent criteria in place of individual impressions.
- Performance tracking monitors improvements across iterations, so earlier scores stay available for comparison.

The lead replaces the spreadsheet with these three parts and runs each new version of the prompt through them.